Capture-and-resume is the recovery strategy for a Claude Messages API stream that stops early. On Claude 4.5 models and earlier, it applies when a network issue, a timeout or another error breaks the stream: the client keeps what it received and picks the response up at the point of interruption, which avoids re-processing the entire response. Tool use and thinking blocks cannot be partially recovered, so resumption starts from the most recent text block. Streams that use structured outputs or strict tools are excluded: their partial output is discarded and the request is sent again. Claude 4.6 and later models use a modified continuation step.